**The `/aiservices/scribe/jobs/{jobId}` path**

`/aiservices/scribe/jobs/{jobId}` is a path template in the Zoom AI Services API that addresses one batch Scribe job through the `{jobId}` placeholder. It supports two operations. GET returns the job's status, and DELETE cancels the job. The AI Services reference in the partner-built Zoom plugin for Claude, part of Anthropic's knowledge-work-plugins repository, gives these operation IDs:

```
GET    /aiservices/scribe/jobs/{jobId}    getBatchJobStatus
DELETE /aiservices/scribe/jobs/{jobId}    cancelBatchJob
```